**Which fields of the wait tool entry are mine to choose?**

New to async tools on the Claude Messages API. I want each wait limited to ten minutes and don't know what's fixed.

**Answer:** Here is the `tools` entry for that limit:

```json
{ "type": "wait_20261101", "name": "wait", "max_wait_seconds": 600 }
```

Copy `type` and `name` exactly, since they are always `wait_20261101` and `wait`. The number is your choice, and you can drop `max_wait_seconds` altogether. It states the longest that one wait can last; the API tells Claude the value, and your application applies it. The wait tool is what Claude calls when it has nothing to do or say until a slow result arrives. The entry needs Claude Opus 4.8 or a newer model, and older ones return a 400 error.